**Bare `compact_20260112` edit rejected once I added `thread`**

*Q: `{"type": "compact_20260112"}` works on my normal Messages calls. On a message thread in Microsoft Foundry it fails with a 400. Is compaction unsupported there?*

It is supported, but message threads take the threshold compaction edit (beta) in one form only. `pause_after_compaction` must be `true`, and `instructions` must be absent. A `trigger` is optional:

```json
{
  "type": "compact_20260112",
  "pause_after_compaction": true,
  "trigger": { "type": "input_tokens", "value": 100000 }
}
```

Your edit lacks `pause_after_compaction`, and every form other than the accepted one returns a 400 error. This thread form is available on the Claude API, Claude Platform on AWS, and Claude in Microsoft Foundry.